A verified organization's threat-intelligence pipeline was written for Claude Mythos 5 and assumes that every response contains a usable answer. It never had a branch for the model declining. The team is now upgrading to Claude Mythos 5.1.

The assumption had a basis. Claude Mythos 5 (`claude-mythos-5`), which succeeded the invitation-only `claude-mythos-preview`, ran no safety classifiers, so `stop_reason: "refusal"` does not occur on it. The `stop_reason` field of a Claude API response tells the caller why generation ended.

Claude Mythos 5.1 (`claude-mythos-5-1`) differs: it runs safeguards that depend on the access program, and code calling it must handle `stop_reason: "refusal"`. Before switching IDs, the team should add a check of that field and give refused items their own path, such as logging them for an analyst, so they are not stored as finished reports.